Sometimes one existing session in Claude Managed Agents (beta) needs a different set of tools or MCP servers partway through. That change can be scoped locally, as an override for the single session, provided the session is `idle` at the time. The application waits for the `idle` state and then calls UpdateSession, `POST /v1/sessions/{session_id}`, with a new `agent.tools` or `agent.mcp_servers`.